Moving content out of `system` or `tools` counts as an edit for Claude API conversations in flight when the change deploys. The harness should keep sending the stored `system` and `tools` bytes to those conversations and give the new bytes to new conversations only. Otherwise each in-flight conversation takes one cold prompt cache miss. Where the preserved-thinking check (which ties thinking blocks to their conversation) is enforced, they are also rejected until their thinking blocks are dropped.